**Q: My MCP App server orders widget instances with `let callSeq = 0` and `++callSeq` on each call. Works great locally, so can I ship it like that?**

Keep that version for demos. The number is part of the election key, the `{createdAt, seq}` pair that your server returns in `structuredContent` so copies of a widget in a Claude conversation can decide which is newest and disable the rest. A counter such as `++callSeq` is per-process, which is enough to demonstrate the pattern. A production server should derive the key from something durable instead. A database row ID is one option, and a version number on the underlying record, such as the cart or dashboard that the widget displays, is another.